**Centralized Management here. Whose permission level is needed to get the Compliance API enabled?**

A parent organization owner's. Under Centralized Management, that's the role that enables the Compliance API.

The answer shifts with the type of organization, so don't copy instructions written for another setup. In a standalone Claude Console organization, meaning one without a parent organization, an organization admin enables it, provided the organization is eligible. In Claude Enterprise, the primary owner turns it on for every linked organization at once. Organizations outside these cases, including those with Enterprise Frontier Safeguards, should follow the "Set up the Compliance API" guide.